**Reconnecting a GitHub organization can restore a Bundle's old access**

When a disconnected GitHub organization is connected again, a Claude Tag Bundle's earlier access to it can start working and show up in the lists once more. The same can happen when the GitHub App regains a repository it had stopped reaching. Other hidden grants matter because they can allow writing: personal account repositories, and GitHub Enterprise hosts that are set up twice or run on a port other than 443. All four kinds are absent from the response of Get Bundle Repositories, in the beta Claude Tag API for Claude Enterprise organizations.